**Five mistaken beliefs about budgets in Claude Managed Agents**

A session budget caps a session's list cost, which is its consumption valued at public list rates. These beliefs about it are wrong.

**"The budget only counts tokens."** Tokens are one of three components, each priced at the list price of the model that served them. Web searches add $10 per 1,000, and running time adds $0.08/hour. A session that runs for five hours and makes 200 searches has accumulated $0.40 plus $2.00 before any tokens are counted. Negotiated discounts are not applied to this total, so a discounted account hits the cap at the same point while possibly being billed less.

**"When `list_cost` shows the cap, the session is paused."** The reported value is rounded to the nearest cent and may differ from the exact amount by up to half a cent in either direction. Enforcement uses the exact amount. A session capped at $10.00 can display $10.00 while still being slightly under and still working. Trust `stop_reason: budget_reached`, or the 400 returned to a `user.message`.

**"An interrupt will shake a paused session loose."** Once every thread is paused at the cap, the API accepts `user.interrupt` and ignores it. The event never shows up in the event list, and the session's state stays as it was. Raising or removing the budget is the way to continue.

**"Each subagent gets its own allowance."** A multiagent session has one budget for all of its threads and no per-thread caps. The threads do pause independently of one another, and each is priced at its own served model.

**"Deployment budgets follow the session rules."** A scheduled deployment's budget is copied onto every session it fires, and it can be cleared and added again. A session's own budget cannot return once it has been removed.